# Troubleshooting a connect token switch on Helm for Claude Enterprise MCP tunnels

The connect token is the credential that an MCP tunnel's tunnel client reads at startup. These entries use the install name `mcp-tunnel`; substitute yours if it differs.

**The new pods never become Ready after changing the Secret name.** Ready means that a pod is connected to Anthropic. On an install where you create the Secret yourself, fall back: keep the old token, put the old Secret name back in `tunnel.connectTokenSecret`, and apply that change. This is why you record the old name before overwriting it.

**You are unsure which Secret the pods use.** After switching to a new Secret, ask the cluster:

```bash
kubectl -n mcp-tunnel get pods -l app.kubernetes.io/instance=mcp-tunnel,app.kubernetes.io/component=gateway \
  -o jsonpath='{..env[?(@.name=="TUNNEL_TOKEN")].valueFrom.secretKeyRef.name}'
```

This prints the Secret name behind `TUNNEL_TOKEN` for the gateway pods. Moving on requires the new name and nothing besides it.

**A secrets tool updated the Secret, but the pods were not restarted.** Since the token is read at startup, the pods need a restart. With a secrets tool, the Secret stays the same. Confirm that it holds the new token, set `tunnel.tokenVersion` to any value other than the current one, and apply. The switch is finished when no old pod remains and each new pod is Ready.

**An install disconnected when the old token was revoked.** Revoking a token disconnects each install of the tunnel stack that uses it. Ask the Owner to leave the old token active until all installs have moved to the new one.